**Briefing: Vertiso Memory's stated terms on data and availability**

*Subject.* Vertiso Memory is a plugin that appears in the Claude marketplace on claude.com under the tagline "Portable, durable memory for every AI agent you use." Its listing presents it as a memory layer for AI agents that is portable and owned by the user. The points below are the listing's own claims.

*What it holds.* After a single connection, an assistant can capture durable facts, decisions, preferences and project context, and recall them later. The listing says that this works across every tool a person uses, so that a new conversation does not have to begin from scratch.

*Ownership and training.* The listing puts its position in two sentences: "Your data is yours. We do not train AI models on your content." The "we" is the maker of Vertiso Memory.

*Third parties.* Memories do go to outside companies. They are sent to third-party providers of large language models (LLMs), and the listing limits the purpose to retrieval and synthesis alone. That transfer falls under those providers' standard no-training API terms.

*Deletion.* The listing states that memories are deletable upon request.

*Geographic reach.* The service is offered worldwide, but not without conditions. It is unavailable where applicable law prohibits it, and also where the service providers that Vertiso Memory relies on do not offer support.